**Blast Radius: support status**

Blast Radius is a Claude Code mod that holds a risky shell command and shows what it would change before it runs. It is shared as-is as part of claude-code-playground, a GitHub repository under the anthropics account. Its README states that it is not an official Anthropic product and that no support or maintenance is implied.